Olu, a platform engineer at a university, holds a compliance API key and a request to erase a file from a Claude project. He is unsure where in the request the key belongs.

Anthropic's example for the Delete project document endpoint, part of the Claude API's Compliance API, sends the key as a bearer token. That means the `Authorization` header contains the word `Bearer` followed by the key. The same example sets `anthropic-version` to `2026-10-21`:

```bash
curl https://api.anthropic.com/v1/compliance/apps/projects/documents/$DOCUMENT_ID \
    -X DELETE \
    -H 'anthropic-version: 2026-10-21' \
    -H "Authorization: Bearer $ANTHROPIC_COMPLIANCE_API_KEY"
```

Olu stores his key in the `ANTHROPIC_COMPLIANCE_API_KEY` environment variable and keeps the double quotes around the `Authorization` header so that the shell expands it. Once sent, the request hard-deletes the project document permanently.